Tomasz generates long lesson plans in a conversation, and one reply ends partway through. His first idea is to send "please continue" as a new user message. In a message thread, the Anthropic Ruby SDK's beta helper that keeps a conversation on the server, there is a direct way. With `resumption` enabled and the `resumption-2026-10-08` beta, a reply can stop before it is complete, and calling `send_message` with no messages resumes it:

```ruby
rest = thread.send_message
```

The step differs when the stop happened inside a runner from `thread.tool_runner`, which runs the tool loop over the thread. In that case Tomasz calls `thread.tool_runner` again instead of `send_message`. Any `add_tools` and `remove_tools` calls that he made on the first runner have to be repeated on the new runner.